**Which files can be downloaded from the Claude Files API**

Downloading through the Claude Files API works only for files that a tool generated, such as a file produced by the code execution tool. A file marked `downloadable: false` cannot be downloaded. In that case the API responds with HTTP status 400 and reports `error_code: "file_not_downloadable"`.